**Plugin versus standalone setup in Claude Code**

A plugin, the directory format that Claude Code loads as one unit, is meant for three situations: sharing a setup with others, installing it in several projects, or publishing versioned releases. Outside those situations a plugin isn't needed. Skills, agents, hooks, and MCP servers each work standalone in a project directory or a home directory, and that arrangement should stay as it is while it serves a single project or a single person.